A retailer's store-operations bot looks up Claude's record for a Slack channel and reports "not found" for anything other than a match. Staff complain that this message appears for an announcements channel shared across the company's whole Enterprise Grid.

The Claude Tag API, in beta for Claude Enterprise organizations only, gives three distinct outcomes when every Slack ID filter is supplied: `slack_workspace_id` for List Slack Workspaces, and `slack_workspace_id` plus `slack_channel_id` for List Slack Channels.

* One item means the channel or workspace is set up, so Claude Tag holds a settings record for it.
* An empty list means it isn't set up under those IDs.
* A `404` means the workspace isn't yours, or it is a Grid workspace that isn't set up.

On an empty list, the bot should allow for a channel shared with a whole Grid being stored under the Grid's ID.